**Reading input and refusing an action from a script**

Kwame, a systems administrator, is comfortable in bash and wants his Claude Code plugin to stop certain file writes. He needs to know how a script receives the details of a tool call and how it says no.

The example command hook scripts in the plugin-dev toolkit's hook migration guide follow one pattern. They read the hook input from stdin with `input=$(cat)` and pull out a field with jq: `jq -r '.tool_input.command'` for Bash, or `jq -r '.tool_input.file_path'` for Write. To reject the operation, they write a message or a JSON object to stderr and run `exit 2`.

```bash
#!/bin/bash
input=$(cat)
file_path=$(echo "$input" | jq -r '.tool_input.file_path')

if [[ "$file_path" == *".."* ]]; then
  echo '{"decision": "deny", "reason": "Path traversal detected"}' >&2
  exit 2
fi
```

The Bash example uses a plain message instead: `echo "Dangerous command detected" >&2`.